A nurse turned founder would rather spend his evenings getting ready for conversations with clinic managers than assembling contacts and building spreadsheets. The outreach exercise in Anthropic's Founder's Playbook divides the labor that way. He gives Claude Cowork his validated interview target profile, the description of the job titles, company types and seniority levels he wants to reach. Then he asks for three things: a prospect list, a personalized outreach sequence, and a tracking sheet. The guide names the sheet's columns: outreach status, follow-up cadence, and interview completion. Once these are set up, he lets Claude Cowork run the coordination while he focuses on preparing for the conversations themselves.